A frontend developer has a change ready, sees builds crawling, and can't tell whether to merge or wait. At Anthropic, the place to look is a channel fed by ci-weather, an agent that the CI team created to communicate the full picture across multiple incidents. As Sachin Malhotra explained in his August 18, 2026 article on Claude Tag, ci-weather compiles information from each incident Slack channel, build metrics, merge queue stats and deploy lag. It then posts a newsroom-style report to one public channel that anyone in the company can read. Engineers can reference that channel rather than pinging the CI team when they are deciding whether to hold their merges or trying to answer "what's wrong with CI?".